Adoption of Claude Enterprise can be driven from inside each team by colleagues who are already enthusiastic about Claude. The recommended approach is to pick two or three such early adopters in every department or team and prepare them with early access, advanced training, talking points and guidance for giving demos. A Slack channel or Teams group lets them support one another, and their contributions should be recognized and rewarded. These people are called champions.